A reporter on deadline is writing about hotlines moving into encrypted chat apps. Her editor wants a build time for one national service and asks whether it can be called the first to do this.

The figure comes from William Bondurant, CTO of RAINN, the Rape, Abuse & Incest National Network. In a Q&A with Anthropic he said: "With Claude Code, we shipped the full Signal integration in roughly 30 days." Signal Messenger is an encrypted messaging platform, and the integration extends encrypted, anonymous access to RAINN's services. On the question of precedence, Bondurant's wording was narrower than "the first": "We're one of the first crisis hotlines where people can actually reach out directly to us over Signal." The reporter can accurately write "roughly 30 days" and "one of the first," attributing both to Bondurant. He also said such an integration used to be months of engineering work.